A newsletter-writing assistant works well, but the editor wants a single holiday issue in a playful voice. The developer's usual trick is to edit the saved setup, run the job, and try to remember to change it back.

Claude Managed Agents (beta) removes that round trip with per-session overrides. An agent is the saved, reusable configuration that sessions reference by ID. Five of its fields can be overridden for a single session without changing the agent: `model`, `system`, `tools`, `mcp_servers` and `skills`.

For the holiday issue, the developer overrides `system`, the system prompt that sets behavior and persona, for that one session. The agent keeps its regular prompt for the following issues. The same approach covers trying a different model or tool list once; a `model` override replaces the agent's whole `model` object.